# Success, tool error or `Err`: choosing a return value in the Rust MCP weather server

A tool method in a Model Context Protocol (MCP) server built on the Rust `rmcp` crate returns `Result<CallToolResult, ErrorData>`. The `get_alerts` tool of the example weather server, which looks up National Weather Service alerts for a US state, shows which form suits which outcome.

**Alerts were found.** Return a successful `CallToolResult` with both channels filled. Its `content` field carries text for people to read, and its `structured_content` field carries JSON conforming to the output schema that the tool advertises.

**The state has no active alerts.** This still counts as success. The structured content is an empty array, and the text reads "No active alerts for this state." No error of either kind is produced.

**The weather API request failed.** Return a tool error result, wrapped in `Ok`. The tool doesn't use `Err(ErrorData)` for this case.

```rust
let Ok(data) = make_nws_request::<AlertsResponse>(&url).await else {
    return Ok(CallToolResult::error(vec![ContentBlock::text(format!(
        "Unable to fetch alerts for {state}."
    ))]));
};
```

Here `make_nws_request` is the server's HTTP helper and `AlertsResponse` is the struct that the API's JSON is parsed into.

**The structured content couldn't be serialized.** This is the case that takes the `Err` path. The `serde_json` failure is mapped to an internal error and propagated with `?`.

```rust
let value = serde_json::to_value(structured).map_err(|e| {
    ErrorData::internal_error(format!("failed to serialize structured content: {e}"), None)
})?;
```

| Outcome | Returned value |
|---|---|
| Alerts found | `Ok`, text plus an array of alerts |
| No alerts | `Ok`, text plus an empty array |
| API request fails | `Ok(CallToolResult::error(...))` |
| Serialization fails | `Err` from `ErrorData::internal_error` |